On Linux SSH hosts, Claude Desktop can be limited to running its programs from a root-owned folder that an administrator stocks, covering the programs that the app would otherwise install there. This puts a task on the administrator for every release: fill the hosts first, then let devices update, or those devices can't connect. The beta setting behind this, `sshHostProgramsPreinstalled`, is set through device management and was added for third-party (3P) deployments in v18.19841.1 on 2026-12-01.